A car dealership's listing tool draws a spending meter for each agent job and unlocks a "top up" dialog when spent equals limit. Now and then the meter reads $6.00 of $6.00 while the agent is visibly still working.

The meter relies on the `list_cost` that a Claude Managed Agents session reports, and that figure is rounded to the nearest cent. It can sit up to half a cent above or below the exact amount, while budget enforcement compares exact amounts. An exact cost of $5.996 is reported as $6.00 without having reached a $6.00 cap, so the session is not yet paused.

The reported number is fine for display but unreliable as a test. The dialog should open on `stop_reason: budget_reached`. The other dependable signal is the 400 returned when a `user.message` is sent at the cap.